**Should I stream the pre-warm so I can watch for the first token?**

*I read that a cache entry becomes readable once the response begins streaming, so I assumed my `max_tokens: 0` call needs `stream: true`.*

Leave streaming off. On the Claude API, `max_tokens: 0` with `stream: true` is an `invalid_request_error`. Waiting for the first streamed token belongs to a different pattern, fan-out, where one real request goes first and the remaining parallel requests follow.

A prompt cache pre-warm has no tokens to wait for. The API runs prefill, writes the cache at your `cache_control` breakpoint and returns immediately with `content: []`, `stop_reason: "max_tokens"` and a populated `usage` block. The cache write appears under `cache_creation_input_tokens`, and zero output tokens are billed. Make it a plain non-streaming call.